# Code review: "Set up our service repository for Claude Tag"

The author wants Claude Tag, where Claude works in the team's Slack channels, to follow the project's conventions and to use an MCP server. An admin has already granted Claude Tag the repository by adding it to a bundle under **Claude's access**. The pull request adds these files:

```text
CLAUDE.md
.claude/rules/testing.md
.claude/rules/style.md
.mcp.json
```

**Comment on `CLAUDE.md` and `.claude/rules/`:** Approved. These are the repository's context files. When Claude Tag clones a repository it has been granted, `CLAUDE.md` loads, and so does each file that matches `.claude/rules/*.md`. The format is the same one Claude Code uses, so there is nothing to rewrite for Claude Tag.

**Comment on `.mcp.json`:** Changes requested. The description says that merging this file gives Claude Tag the server, and it won't. Claude Tag does not load a repository's `.mcp.json`, even though it loads the context files next to it. After the merge, Claude Tag would still have no access to the server.

Either of two routes works:

1. Add the MCP server as a connector.
2. Ship the file in a plugin, the package format that bundles skills. Put `.mcp.json` next to the plugin's `.claude-plugin/plugin.json`, attach the plugin, and then add the credential the server needs.

For the second route, the plugin would contain:

```text
.claude-plugin/plugin.json
.mcp.json
```

**Summary:** Keep the three Markdown files as they are. Correct the pull request description, and ask an admin to set up the connector or to attach the plugin and add its credential.